# Side by side: Compliance Access Keys and Console Admin API keys

The Claude Compliance API accepts two kinds of key in the `x-api-key` header, and they differ in which scopes (named permissions) they can carry.

| | Compliance Access Key | Console Admin API key |
| --- | --- | --- |
| Prefix | `sk-ant-api01-...` | `sk-ant-admin01-...` |
| `read:compliance_user_data` | Present only if selected at creation | Cannot be held by a key from the Claude Console's Admin keys page |
| Typical reason for a 403 on user data | Scope was left unselected | Wrong key type |

"User data" covers the chats, messages, files, artifacts, projects, sessions, organization users, user preferences and group-members endpoints. To reach them, create a Compliance Access Key in claude.ai and select `read:compliance_user_data`. When the request should really touch only the Activity Feed, aim the Admin API key at `GET /v1/compliance/activities`, where values like `claude_chat_created` can be passed in the `activity_types[]` filter.

Compliance Access Keys also differ among themselves in two ways.

**Reading versus deleting.** `delete:compliance_user_data` is a scope of its own, kept apart so that a read-only audit key cannot destroy content. A key without it gets a 403 `permission_error` on any `DELETE` of chats, files, projects or code artifacts, and the remedy is a new key with that scope selected.

**Deletion reach.** For projects in the new projects experience, origin matters. A Compliance Access Key created in claude.ai after June 2026 deletes them only within the organization where it was created. Keys created at admin.claude.com can delete them in any organization under the parent organization, as can most older keys that work across all organizations.